**Q: Secure coding guidelines usually get ignored. How does Anthropic make them stick?**

It encodes them in CLAUDE.md files and references to org-wide skills, so that code follows the best practices the minute it is generated. Anthropic Deputy CISO Jason Clinton wrote on July 21, 2026 that teams previously observed recurring vulnerabilities and created guidelines to address them, but those guidelines were difficult to enforce and rarely standardized. Anthropic's approach works as a closed loop: once an agent discovers a bug class, the relevant file is updated to prevent it from recurring in future code. Clinton cautions that this "doesn't mean all code comes out perfect," and his team reviews the code as well.